A benchmarking harness at an interactive-fiction studio loops over model names to see how each handles an autonomous plot-consistency check. Its author has covered Opus, Sonnet and Haiku and asks whether the Fable and Mythos names can join the loop. Claude Managed Agents (beta) lists seven such models as supported. Three are Fable: `claude-fable-5-2`, `claude-fable-5-1` and `claude-fable-5`. Four are Mythos: `claude-mythos-5-2`, `claude-mythos-5-1`, `claude-mythos-5` and `claude-mythos-preview`. The extra Mythos entry is the preview model, which has no Fable counterpart among the supported IDs. Since the model is one of the things an agent defines, together with its system prompt, tools, MCP servers and skills, the harness passes each ID as `model` when it calls `client.beta.agents.create` in the Python SDK.